`managed-agents-2026-04-01` is the beta header for Claude Managed Agents, which is offered in beta on two platforms: the Claude API and Claude Platform on AWS. Sessions in Managed Agents are stateful resources, and their transcripts persist until you delete them. The feature isn't eligible for Zero Data Retention (ZDR), apart from one exception, self-hosted Managed Agents under Legacy ZDR.